"AI Fluency for educators" is a Claude Academy course of 4 lessons and 1 quiz, lasting 1.5 hours. It helps faculty, instructional designers and education leaders apply the 4D framework (Delegation, Description, Discernment, Diligence) to course design, learning materials and teaching practice. "AI Fluency for students" brings that framework to student life in 5 lessons and 1 quiz over 3 hours, with a focus on learning, career planning and academic success.